**Two sites and nothing else**

A support team lead wants Claude to answer from the company's product documentation and wiki only. Anders, who runs the team's Linux machines, has been telling agents to repeat that wish in every prompt.

The site policy of the built-in browser in Claude Desktop on third-party (3P) puts the limit in configuration. Anders sets `builtinBrowserDefaultDomainPolicy` to `block`, so Claude can open only the listed entries:

```json
{
  "builtinBrowserEnabled": true,
  "builtinBrowserDefaultDomainPolicy": "block",
  "builtinBrowserAllowedDomains": ["docs.example.com", "wiki.example.com", "*.wiki.example.com"]
}
```

The wiki appears twice because a `*.` wildcard covers every subdomain but not the bare domain. The Linux managed file and a bootstrap server both use this JSON. With a bootstrap server, `builtinBrowserEnabled` must be in the configuration that the server returns. The policy restricts Claude, not the agents, and it doesn't apply to `localhost` or other loopback addresses.